`Anthropic::Client.new` builds the Claude API client in the Anthropic Ruby SDK, and the quickstart passes it no arguments. The client's `messages.create` method performs the Messages API call. It receives `model:`, set here to `Anthropic::Model::CLAUDE_OPUS_5_6` for `claude-opus-5-6`; `max_tokens:`, in snake_case; and `messages:`, an array of hashes that each have a `role` and a `content`.

```ruby
require "anthropic"

client = Anthropic::Client.new

message = client.messages.create(
  model: Anthropic::Model::CLAUDE_OPUS_5_6,
  max_tokens: 1000,
  messages: [{role: "user", content: "Describe how a compost pile heats up."}]
)
```